**Sessions, cancellation, custom tools and custom paths in the Claude Code SDK**

Three August 2025 releases widened what the Claude Code SDK (later renamed the Claude Agent SDK) could do. Working with sessions and tracking permission denials became possible on August 14 in 1.0.77. Supplying custom tools as callbacks became possible on August 27 in 1.0.94. Between them, 1.0.82 on August 16 let developers cancel requests and search custom paths, the latter through an option called `additionalDirectories`.